Sofia wants her authorization server to issue broader credentials when a manager, rather than an intern, asks Claude for something in Slack. She went looking for a user or role field in the token.

Claude Tag's identity token, used by Federated agent access, doesn't have one. It carries no claim naming the person behind the request, and no `groups`, `roles` or `scope` claims. Three names, `platform_user_id`, `actor_sub` and `account_id`, are reserved and absent from every token, so no rule should depend on them.

An absent claim is left out of the token entirely and is never sent empty, so testing for an empty string won't detect it. What the token does identify is the organization and the agent, so Sofia bases her server's decisions on `sub`, or on `tenant` and `agent_id`, which repeat its two parts.